"What do I put in the handoff ticket?" asks a cloud contractor who has just built an Azure key for a fleet-maintenance chatbot and is leaving the Claude setup to the client's admin. For a customer-managed encryption key (CMEK) stored in Azure Key Vault, the person who adds the key in Claude Platform or Claude Enterprise needs three values: the vault URI, the key name and the tenant ID.

The key name is whatever was passed to `--name` when the key was created. The other two are the vault's `properties.vaultUri` and `properties.tenantId`, which `az keyvault show --name <your-vault-name>` can return through `--query`. The contractor writes those three into the ticket. A client ID doesn't belong there, because the **Client ID** field in the key details form is left empty.